**If today's checkpoint signature verifies, why bother saving yesterday's?**

A single run only tells you that the Access Transparency transparency log (in beta) is consistent today. A checkpoint is the signed statement that commits to all entries so far, and Anthropic publishes a new one whenever your log grows. A signature by one of Anthropic's published log keys proves where a checkpoint came from. Showing that the history you saw earlier only grew takes a consistency proof from a checkpoint you kept.

So write the last checkpoint you verified to durable storage. With it, you can say the log has been consistent since you began watching. Schedule the check no less often than daily; running it every hour is reasonable.